**How to Match a Checking Task to a Workflow Pattern**

Many agent systems include a model call whose job is to check something. Anthropic's guide "Building Effective AI Agents" offers examples that point to three structures. Sectioning and voting are forms of parallelization, where calls run simultaneously. Evaluator-optimizer is a loop in which one AI system generates and another gives feedback.

**To screen queries while answering them, use sectioning.** The guide's guardrail example has one model process user queries while another screens for inappropriate content.

**To automate evaluations of a model, use sectioning again.** Assign each call a different aspect of model performance to evaluate.

**To review code for vulnerabilities, use voting.** The guide says this approach works well when several different prompts review the code.

**To judge whether content is appropriate, voting also fits.** Run multiple prompts and use different vote thresholds to balance false positives and false negatives.

**To improve content through revision, consider evaluator-optimizer.** First confirm that clear evaluation criteria exist and that iterative refinement through AI feedback loops provides demonstrable value. The guide lists code generation with security requirements among the pattern's strengths, along with literary translation, professional communications where tone matters, and research tasks needing multi-step reasoning with validation. Security therefore appears twice in its examples: voting for reviewing code, and evaluator-optimizer for generating it.

**Check the operating conditions before adopting the loop.** The guide says not to use evaluator-optimizer for real-time applications requiring immediate responses, for simple routine tasks like basic classification, or in resource-constrained environments with strict token budgets.